**Post-mortem: one session's notes were still on disk for the next**

*Setup.* A Go `EnvironmentWorker` served a self-hosted Claude Managed Agents environment from a single host. Sessions ran in-process, shared a filesystem and used memory stores, which the SDK worker downloads under `/mnt/memory/`.

*What happened.* The host killed the worker during a session. After a restart, an agent in a different session listed `/mnt/memory/` and found the earlier session's files.

*Why.* The worker deletes the working copy when it tears a session down. A killed worker never reaches teardown, so the files remain. The team had assumed that Anthropic managed those files, but ownership is divided: the store and its version history are hosted by Anthropic, while the local copy is the operator's for the duration of the session, along with permissions and isolation between sessions on a shared filesystem.

*What else we checked.* Anthropic issues a `secret` (`ANTHROPIC_WORK_SECRET`) with every claimed work item, and the in-process worker collects it without our code creating or handling it. We confirmed that it appeared in no log, image or shared volume, as it belongs solely to the sandbox serving its session.

*Actions.* Each falls under duties that self-hosting assigns to the operator:

- Clear leftover memory directories after any abnormal worker exit.
- Reduce the tool process to least privilege and harden the container.
- Add egress rules, because none apply by default.
- Name an owner for holding and rotating `ANTHROPIC_ENVIRONMENT_KEY`.
- Set log retention and redaction rules.
- Give each trust boundary its own workspace and environment before any untrusted code runs.